**`--remote-control-session-name-prefix` in Claude Code**

The `--remote-control-session-name-prefix <prefix>` flag sets the prefix that Claude Code uses for auto-generated Remote Control session names. Remote Control is the feature for controlling a session from claude.ai or the Claude app. The prefix applies when no explicit name is set. It defaults to the machine's hostname, which produces names like `myhost-graceful-unicorn`.

```bash
claude remote-control --remote-control-session-name-prefix dev-box
```

Setting the environment variable `CLAUDE_REMOTE_CONTROL_SESSION_NAME_PREFIX` has the same effect.